**Why a Claude Code plugin avoids fixed paths**

The location where a plugin ends up on a user's machine is unknown at the time it's written, so a hard-coded path to a bundled script or a cache can't be relied on. Claude Code solves this by filling in path variables. Bundled files are reached through `${CLAUDE_PLUGIN_ROOT}`, stored data through `${CLAUDE_PLUGIN_DATA}`, and the directory where the session usually started through `${CLAUDE_PROJECT_DIR}`.

```text
${CLAUDE_PLUGIN_ROOT}/package.json
${CLAUDE_PLUGIN_DATA}/node_modules
```